**Finding who sent a message in a Bedrock session thread**

To learn which AWS IAM role sent a message in a Claude Managed Agents (beta) thread on Amazon Bedrock, a client reads the sender details on the streamed event. In Anthropic's example response for Stream Session Thread Events, they look like this:

```json
"sent_by": {
  "arn": "arn:aws:iam::111122223333:role/ExampleRole",
  "role_id": "AROAEXAMPLEID",
  "type": "role_actor"
}
```

That `sent_by` object belongs to a `user.message` event, which also includes the message blocks in `content` (for example `{"type": "text", "text": "Summarize claim 2291."}`), a `sevt_`-prefixed `id`, and the time in `processed_at`.